**After we verified a second domain for Compliance API Activity Feed coverage, some people couldn't log in. What happened?**

Most likely your parent organization requires SSO. Verification does what you wanted: the feed starts recording account-level activities, such as sign-outs and trusted device changes, for members on that domain. It also extends the SSO requirement to the new domain, for the same products.

The requirement reaches every person whose email address is on that domain, whether or not they are a member of your organization. All of them must then use SSO, and anyone missing from your identity provider is unable to sign in. Compare the people on a domain against your identity provider before you verify it.